The ARN template for the `workspace` resource type on Claude Platform on AWS has three placeholders:

```text
arn:aws:aws-external-anthropic:{region}:{account-id}:workspace/{workspace-id}
```

`{workspace-id}` takes the tagged workspace ID, which begins with `wrkspc_` and is identical to the value passed in the `anthropic-workspace-id` header. `{region}` is always populated, and it matches the region the workspace is bound to. `{account-id}` fills the segment between those two. AWS IAM identifies a workspace resource by the completed string.